Technicians at a bottling plant pick up tablets at the six o'clock shift change and question a maintenance assistant loaded with thick machine manuals. The first answer lags, and the developer wonders whether loading the manuals in advance justifies the expense.

On the Claude API this is prompt cache pre-warming: a `max_tokens: 0` request that writes the shared prefix (the prompt's common opening) to the cache for a normal write charge. It pays off only when three conditions all hold:

- Users see first-request latency, as in chat, voice or interactive use, not background jobs.
- The shared prefix is large enough that a cold write is noticeably slow.
- A moment exists before traffic, such as app startup, worker boot, post-deploy or the start of a scheduled window.

The tablet assistant meets all three. The plant's overnight report job fails the first, so it gets no pre-warm.